Handed a week of egress proxy logs, a new hire at a piano-tuning marketplace is told to confirm that the scheduling agent's server talks only to what it should. The log shows hostnames, and he has no baseline to compare them with.

A self-hosted Claude Managed Agents server connects only to a fixed set of destination types, which makes a baseline possible. The types include the inference provider that answers model calls, the database, allowed MCP servers and Git hosts, token endpoints on hosts in `mcp.allowed_hostnames`, and services that the operator configured, such as an OpenTelemetry collector.

The check has two steps. First, write down which hosts this deployment uses for each destination type. Second, search the egress proxy or firewall log for any host outside that set. The baseline covers only the server: workers, which run the agent's tools, and the optional egress gateway make connections of their own.